Token cost can track the size of a final answer instead of the size of every tool result along the way. On the Claude API this happens when a script loops over, filters and branches on tool results in the code execution container, and Claude receives just what the script outputs at the end. A long list of orders, for example, can be filtered down before Claude sees it. The feature that works this way is programmatic tool calling (PTC).